Telling an agent what to do in Claude Managed Agents is done by sending an event to its session. You wrap the request in a text block, put that block in the `content` list of an event typed `user.message`, and hand the event to `client.beta.sessions.events.send` in the Python SDK. Here `session` is the object that `client.beta.sessions.create` returned.

```python
message = {
    "type": "user.message",
    "content": [{"type": "text", "text": "Review the auth module"}],
}
client.beta.sessions.events.send(session_id=session.id, events=[message])
```